During code review of a ticket-routing service that calls `claude-haiku-5-5`, one check is whether the request includes fields that this model's guidance says to leave out. Three names belong on that checklist: `temperature`, `top_p`, and `top_k`. If a reviewer finds any of these sampling parameters in a call to Claude Haiku 5.5, the fix is to delete the field so that the request goes out without it.